Workloads containing protected health information (PHI) need an organization of their own, with HIPAA readiness enabled, when a company also uses Enterprise Frontier Safeguards on Claude Models on Google Cloud (Anthropic managed). The reason is that this beta feature sits outside the company's Business Associate Agreement and isn't HIPAA-eligible. Sending PHI to a workspace with Enterprise Frontier Safeguards turned on is not allowed.